# Reference Card: Turning Java Values into `JsonValue` for Claude API Requests

`com.anthropic.core.JsonValue` is the Anthropic Java SDK class that represents a raw JSON value. Its `from(...)` method is the simplest way to make one.

| JSON wanted | Java expression |
|---|---|
| `null` | `JsonValue.from(null)` |
| `true` | `JsonValue.from(true)` |
| `42` | `JsonValue.from(42)` |
| `"Hello World!"` | `JsonValue.from("Hello World!")` |
| `["Hello", "World"]` | `JsonValue.from(List.of("Hello", "World"))` |
| `{ "a": 1, "b": 2 }` | `JsonValue.from(Map.of("a", 1, "b", 2))` |
| `{ "a": [1, 2], "b": [3, 4] }` | `JsonValue.from(Map.of("a", List.of(1, 2), "b", List.of(3, 4)))` |

A list becomes an array, a map becomes an object, and the two can be nested inside each other to any depth.

## Use 1: an undocumented property on a nested class

Nested header, query parameter and body classes accept extra properties through `putAdditionalProperty()` on their own builders:

```java
Metadata metadata = Metadata.builder()
    .putAdditionalProperty("secretProperty", JsonValue.from("42"))
    .build();
```

The object is attached with `.metadata(metadata)` on the `MessageCreateParams` builder, and `_additionalProperties()` on the built `Metadata` retrieves what was added. For security reasons, this method and every other `putAdditional` method should receive only trusted input data.

## Use 2: an unusual value for a documented parameter

When a documented JSON body parameter or property needs a value that is undocumented, or that the SDK doesn't support, give a `JsonValue` to that parameter's builder method. As an illustration, `.stopSequences(JsonValue.from("STOP"))` puts a string where a list is documented.

Three fields of a Messages request are excluded: `model`, `maxTokens`, and `thinking` when its value is non-null. The SDK inspects them ahead of sending, so both `create()` and `createStreaming()` fail with an `AnthropicInvalidDataException`.